**Q: I asked my MCP server for one resource and expected one object back, but the example Python code indexes into something with `[0]`. Why?**

The index is there because the response holds a list. When a Model Context Protocol (MCP) client requests a resource, the server returns a result with a `contents` list. The Python client takes the first element, since it typically needs only one resource at a time:

```python
result = await self.session().read_resource(AnyUrl(uri))
resource = result.contents[0]
```

Here `AnyUrl` comes from pydantic and wraps the URI string. After the second line, `resource` is the item you work with: its MIME type tells you how to parse the content, and for text resources `resource.text` holds the content itself.